`anthropic.BetaManagedAgentsAgentToolConfigParamsUnion` is the element type of `Configs`, the list of per-tool settings on the Claude Managed Agents agent toolset in the Go SDK (beta). Two elements remove the toolset's web tools while the toolset itself stays on the agent. The `OfWebFetch` element disables web fetch and the `OfWebSearch` element disables web search, each through `Enabled: anthropic.Bool(false)`.

```go
OfAgentToolset20260401: &anthropic.BetaManagedAgentsAgentToolset20260401Params{
    Configs: []anthropic.BetaManagedAgentsAgentToolConfigParamsUnion{
        {OfWebFetch: &anthropic.BetaManagedAgentsWebFetchToolConfigParams{Enabled: anthropic.Bool(false)}},
        {OfWebSearch: &anthropic.BetaManagedAgentsWebSearchToolConfigParams{Enabled: anthropic.Bool(false)}},
    },
},
```